**Effort for hard, unattended problems in Claude Code**

Some jobs are difficult enough that you want Claude Code to work through them alone, with a hunt for security vulnerabilities being one example. The effort level intended for these is `max`:

```text
/effort max
```

More reasoning does not always pay off, though. At this level the gains can taper off and Claude tends toward overthinking, so try it on representative work first and widen its use only after seeing the results.